Each quarter, an IT manager at an architecture firm assembles a report on how staff use Claude by collecting screenshots and asking team leads what projects exist. He wants one place that shows people, conversations, documents, and administrative changes together. PineSMITH, from ForceAI Security, integrates with the Claude Compliance API to provide enterprise visibility into Claude activity, users, chats, files, projects, governance events, and audit-ready compliance data.

The Compliance API is how security platforms read Claude data, and it is available to Claude Enterprise plans and Claude Platform customers, although conversation content is available only for Claude Enterprise. At his Enterprise organization, the Primary Owner must enable it from Organization settings > API. An access key comes from "+Create key" under Keys on that page, and the ForceAI Security setup guide covers the connection to PineSMITH.